Tanium Cloud, Tenable Hexa AI, and CrowdStrike Charlotte AI are partner products listed on Claude Marketplace. The Tanium Cloud listing offers "Real-time visibility and control across every endpoint." Tenable Hexa AI, per its listing, automates complex security workflows and transforms exposure intelligence into continuous action. CrowdStrike Charlotte AI's listing says the product accelerates outcomes with autonomous intelligence.